When you design a JSON schema for structured outputs or a `strict: true` tool in a HIPAA-enabled Claude API organization, write it so that nothing in it is specific to a patient. Protected health information (PHI) is not allowed anywhere in the schema definition. The details about an individual patient still have a place in the request, and only one: message content, which HIPAA safeguards protect.